A developer who wants to build a shopping agent for customers or a merchant agent for back-office staff on the packages in anthropics/commerce-agents, or who wants to move an existing agent onto those packages, has a Claude Code plugin made for that work. It ships six skills and four commands, lives in the same Anthropic GitHub repository as the packages, and is named commerce-builder.